# Two Ways Through the Zoom WebSockets Runbook: Checklist and Decision Tree

The Zoom plugin, a partner-built Claude plugin in the anthropics/knowledge-work-plugins repository, includes a WebSockets preflight runbook that can be read forward from setup or backward from a symptom.

**Forward, as a checklist.** The numbered checks run from OAuth token generation through subscription configuration, connection URL and auth, and runtime reliability to event processing semantics. Quick probes, a fast decision tree, and a WebSockets vs webhooks guardrail come afterward. Each check states what a correct setup contains. The token check, for instance, calls for S2S (server-to-server) credentials and the account ID, names `https://zoom.us/oauth/token` as the endpoint, and says to refresh the token before it expires. The reliability check asks for reconnect with backoff, handling of heartbeat/ping-pong and connection lifecycle events, and prevention of duplicate consumers if multiple workers run. Its minimal policy is more specific: exponential backoff with jitter, a cap on retries with an alert after sustained failures, and a single active consumer per subscription stream in each environment.

**Backward, as a decision tree.** The tree starts from observed behavior and names the causes to examine.

| Symptom | Causes named by the runbook |
|---|---|
| Connection refused or closed | Invalid token, wrong URL, or subscription config issue |
| Connected but no events | Wrong event selection or no triggering activity |
| Event storms or duplicates | Missing dedupe/idempotency logic |

The two readings overlap. A refused connection leads back to the first three checks, a silent connection to the subscription check, and duplicates to the check on event processing semantics.